Does Anthropic have anything I can watch on using Claude agents at a bank or investment firm?

Yes. Anthropic offers an on-demand webinar called "Claude for Financial Services: Putting agents to work." Its listing describes it as a practitioner's session on Claude capabilities specifically for financial services. The session has two broad aims. It shows Claude taking on the analyst-grade and operations-grade work that fills a practitioner's day, and it walks through how to deploy an agent against common workflows. In that walkthrough the agent is wired into the data and tools that a team already uses.